**The Claude Code error `blocking because Git Bash wasn't found`**

This text appears in Claude Code on Windows when Git Bash is absent:

```text
blocking because Git Bash wasn't found, so only exit code 0 or 2 counts as this hook's verdict.
```

It means a shell-form command hook (one run through a shell) on `PreToolUse`, `PermissionRequest`, or `PreSkillShellCommand` failed or timed out with `onFailure` unset, and the tool call or injected command was blocked. In that setup, every exit code other than 0 or 2 is a failure, even if the hook printed JSON that doesn't deny the call. The debug log shows why the hook failed.